**While writing a switch over fallback credit `reason` values I found `continuation_excluded`. What should that branch do?**

Nothing, because the Claude API never returns it. A continued response is a fallback credit (beta) retry that adds the refused model's partial output so another model can carry on. When the request can't be continued, that retry gets a 400 error in both redemption modes, `strict` and `best_effort`, so the case never shows up as a `reason`. Handle it in your error path.

One related case belongs there too. If a continued response has a token that fails, `strict` mode returns a 400 error, and `best_effort` mode also returns a 400 error on models that reject prefill.